Someone inside a breakout room who needs the host's help can send a request from a Zoom Windows Meeting SDK app. In the Zoom plugin's breakout rooms example, the request goes out only while the host is absent from that room, which it determines from `IsHostInThisBO()` returning false. The request is made with `IBOAttendee::RequestForHelp()`, part of the Attendee role, and the example logs its bool result as "sent" or "FAILED".

```cpp
if (!attendee->IsHostInThisBO()) {
    bool success = attendee->RequestForHelp();
}
```